`sts:GetWebIdentityToken` and `sts:TagGetWebIdentityToken` are permissions that a company's AWS role must include before it becomes an Enterprise Frontier Safeguards (EFS) platform on Amazon Bedrock, serving Claude to its own customers. Two other AWS requirements accompany them: AWS CLI 2.42.0 or later, and an AWS account for customers' traffic. That account must not be one that has EFS for the company's own traffic or one with zero data retention. Platform setup turns off EFS and Enterprise Data Controls for the account, which could end its zero data retention too.